**Ten minutes, ten seconds, two seconds, four seconds**

Four durations govern Anthropic's Python sample that renews the tokens of a customer linked through Linked billing, which uses the Claude Platform OAuth beta. The ten-minute margin before expiry is `REFRESH_MARGIN_SECONDS = 600`. Ten seconds for an answer and two for connecting appear together as `REQUEST_TIMEOUT = httpx2.Timeout(10, connect=2)`. The four-second window for a resend is `SECOND_REQUEST_DEADLINE_SECONDS = 4`, and it has to remain under the read timeout of 10 seconds. The remaining settings are strings: the endpoint `https://auth.claude.com/v1/oauth/token` is `TOKEN_URL`, your `clid_`-prefixed app ID is `CLIENT_ID`, and `urn:ietf:params:oauth:client-assertion-type:jwt-bearer` is `JWT_BEARER`.